**Domain claiming in Claude Enterprise**

When a company adopts Claude Enterprise, some of its employees may already use Claude through personal accounts registered with their work email addresses. Domain claiming is the feature that brings those accounts in. With it, an Enterprise admin can discover the personal Free, Pro, and Max accounts on a verified company domain, claim them, and migrate them into the Enterprise workspace. The organization can consolidate accounts on the first day of its deployment, and the people who hold those accounts have a way to keep their work.

Only Enterprise plans support domain claiming. It behaves the same for a plan bought directly from Anthropic and for one bought through the AWS Marketplace. The Team plan offers less: its admins can verify a domain and stop new personal accounts from being created, but they have no means of claiming or migrating accounts that already exist. A person on a Team plan may still choose to migrate their own personal account.

A claim deals with existing accounts on a fixed schedule. The migration window opens on the date the admin initiates the claim and lasts 30 days. That length never changes, because custom deadlines aren't supported. The deadline is one date for the whole claim, shared by every covered account, and no per-user timer exists.

Future accounts are handled by domain capture, the organization-level setting that an admin turns on to begin a claim. Once domain capture is enabled, a new account created on the domain goes straight through single sign-on (SSO) and the Enterprise workspace. No personal account is created for that person.